A student taking over a civil rights matter opens the transition memo expecting the full text of every draft and every phone note. He finds file paths and a few lines, and wonders whether something was cut off.

Nothing is missing. The `/semester-handoff` memo template in Anthropic's legal-clinic plugin, in the anthropics/claude-for-legal repository, labels its documents section "Pointers, not content." Each entry takes this form:

```markdown
- [Date] [Document type] — [path or file reference] — [status: filed / drafted / in review queue]
```

He follows each path to read the document itself. The communications history is likewise only a three-line summary of recent contact patterns. The template expects the incoming student to read the full log, kept at `~/.claude/plugins/config/claude-for-legal/legal-clinic/client-comms/[case-id]/log.md`.